**How does Claude Code keep a mod's implementation of a noun from slowly diverging from the types everyone else codes against?**

Both sides depend on one file. A mod that adds a noun to `$` declares it on `EngineInterface` in its noun contract, `types/index.d.ts`, and the mod's own hooks import the noun's types from that folder. In the `telemetry` mod the import looks like this:

```ts
import type { Telemetry } from '../types'
```

On top of that, whatever value the mod's `engine.create` hook returns is type-checked against the noun's entry on the interface, here `EngineInterface['telemetry']`. Since callers read that same contract, the implementation cannot drift from what they see.